Claude Academy's Teaching AI Fluency course presents various types of AI Fluency assignments, including outcome-based, process-based and reflection-based ones. Outcome-based work centers on products, process-based work documents decision-making, and reflection-based work develops metacognitive awareness. An educator does not have to use all of them, and can focus on a single type or use a combination.